**Why a console-only setting doesn't stop a new session**

A fresh session in a Claude Code self-hosted environment (public beta, Team and Enterprise) begins with nothing cached from the organization's server-managed settings. An instruction to halt on a failed fetch can't help if it exists only in the claude.ai admin console, because the session doesn't have it at that point. Should the fetch fail, the session proceeds without those settings until a subsequent fetch works. Except on runners for Claude Tag channel sessions, close this gap by also placing the key in the runner image's `managed-settings.json`:

```json
{
  "forceRemoteSettingsRefresh": true
}
```